**Ending a Managed Agents session without losing its history**

A team that has finished with a Claude Managed Agents session but wants to review what the agent did later needs the history to survive while the session stops taking events. That outcome comes from archiving. If instead nothing about the session should remain, including the record, the events and the sandbox tied to it, the operation is deletion, which cannot be reversed. In the Python SDK for this beta feature, the first is `client.beta.sessions.archive(session.id)` and the second is `client.beta.sessions.delete(session.id)`.